**How do I give my support agents a view of the customer's browser with Zoom Cobrowse without building a whole agent UI?**

Use an iframe. The zoom-cobrowse-sdk skill, part of the partner-built Zoom plugin in the anthropics/knowledge-work-plugins repository, shows an agent page that asks your own token service for a JWT and then points an iframe at the Zoom agent portal:

```javascript
const response = await fetch("https://YOUR_TOKEN_SERVICE_BASE_URL", {
  method: "POST",
  headers: { "Content-Type": "application/json" },
  body: JSON.stringify({
    role: 2,
    userId: "agent_" + Date.now(),
    userName: "Support Agent"
  })
});
const { token } = await response.json();

const iframe = document.getElementById("agent-iframe");
iframe.src = `https://us01-zcb.zoom.us/sdkapi/zcb/frame-templates/desk?access_token=${token}`;
```

In the request body, `role: 2` marks the caller as an agent (1 is the customer), and `userId` and `userName` go along with it. The returned token becomes the `access_token` query parameter of the desk URL.